**Q: Are there webhook events for a session being modified, finishing its outcome evaluation, or hitting its budget? And does the budget one include the amount?**

All three exist in the Claude API's beta webhooks. The event types are `session.updated`, `session.outcome_evaluation_ended` and `session.budget_reached`, and you read them from `data.type` on the `BetaWebhookEvent` payload.

Their data objects share one shape. Besides `type`, each has `session_id`, `organization_id`, `workspace_id` and `id`. The `session.budget_reached` data has no field for an amount, and the `session.outcome_evaluation_ended` data has no field for the evaluation result. What you get is the identity of the session that triggered the event, in `session_id`. Use that field rather than the `id` within `data`, which is deprecated.